After an update, a QA engineer's Windows PC starts stopping tool calls whenever his team's pre-call check script fails. The PC has no Git for Windows, and the hook carries `"shell": "powershell"`.

This came with Claude Desktop v4.29.0 (2026-10-27) for third-party (3P) deployments. On PCs without Git for Windows, a failed `PreToolUse` or `PermissionRequest` hook with `"shell": "powershell"` was changed to block the call. The exceptions are hooks that set `args` or `"onFailure": "continue"`.

The engineer finds that the script was really written for Bash. The fix for such a hook has four steps:

1. Remove `shell` from the hook.
2. Add `"onFailure": "block"` so that it keeps blocking.
3. Install Git.
4. Reopen Claude.